**How do I turn off the SDK's tracing from my own code?**

I'm fairly new to this. Our app already has OpenTelemetry set up, and I'd like the Anthropic client from the google-cloud-sdk package (TypeScript SDK) to stay out of it. Is there an option I can set when I create the client?

Yes. Pass this option to the client:

```ts
openTelemetry: false
```

It disables the native OpenTelemetry tracing that version 0.1.0 (2026-10-14) of the google-cloud-sdk package in Anthropic's TypeScript SDK introduced. With tracing left on, the SDK creates spans through your app's global tracer provider, if one is registered, and requests get trace context headers from the global propagator. Setting `ANTHROPIC_OPEN_TELEMETRY=false` is the other way to switch it off.